An integration that has to look at sub accounts' Zoom Phone data and also change it finds both kinds of API under one classic Zoom OAuth scope. Get a user's profile reads data, while Update a user's profile settings and Delete a phone number modify it. Get, List and Download calls sit next to Add, Create, Update, Assign and Delete calls in the API list for `phone:master`, as shown in the partner-built Zoom plugin's classic scopes reference in Anthropic's knowledge-work-plugins repository.